Adding a person to a synced group and changing what that group may do are separate tasks in Claude Enterprise, and confusing where each one is done is a common mistake. Permissions are edited in Organization settings. Membership, provided the organization's groups sync, is edited outside Claude, in the system where the groups are defined and from which the identity sync reads them. That system is the company's identity provider, which may be Okta, Microsoft Entra ID, or an equivalent.